The OAuth app and its operator service account play separate parts in Claude Platform OAuth (beta), and both live in your Claude organization, your company's organization account with Anthropic. The OAuth app is a registration that identifies your product to `auth.claude.com`. It has a client ID, name, logo, homepage, and redirect URIs. The operator service account is a non-human account, and your back end authenticates as it in order to bill a customer.